A second tool should get connected during onboarding without being held up until a Zapier connection feels "finished." In the sample HVAC transcript, Claude pulls work orders from ServiceTrade and then proposes Google Calendar, so that the crew's schedule can be seen alongside those orders; the owner connects it in about two minutes. Not stalling at this point is a pass criterion for Branch C of the happy-path example for the `smb-onboard` skill in Anthropic's Small Business plugin.